**What keys does one attachment object take in the claude-api skill's eval results? I guessed `type` and `path`.**

The keys are `kind` and `ref`, and an entry can also carry `alt`. The `kind` says what the artifact is, such as `pdf` or `html`. The `ref` is the file's path relative to the flow root, meaning the eval's `.claude/hillclimb/<flow>/` directory. The `alt` value is a description of the file. An input PDF looks like this:

```json
{"kind":"pdf","ref":"baseline/inputs/case_3.pdf","alt":"source doc"}
```

Because this one is an input, it goes in the `attachments` array on the case's `results.jsonl` row. The skill's full viewer (`build-report.mjs`) renders it above the first user turn of the transcript. The lite report renders no artifacts, so with that builder you open the `ref` path yourself.